Any organization on Claude Models on Google Cloud (Anthropic managed) may ask for higher limits through its Anthropic account representative or through https://claude.com/contact-sales. For three groups, that is the required path: those with customer-managed encryption keys (CMEK) turned on, those under a zero data retention (ZDR) arrangement, and those with HIPAA readiness enabled. In the Claude Console, they either get an error when sending the request form or find **Contact sales** on the Rate limits page.